**How a Zoom sidebar app talks to its camera or immersive instance**

Under the Zoom Apps SDK Layers API, the sidebar app and the camera or immersive app run as separate instances, so changing overlay text from the sidebar means sending a message across. No `connect()` call comes first, since messaging already works among instances of one app. The Layers API reference of the partner-built Zoom plugin (Anthropic's knowledge-work-plugins repository) has the receiver register `zoomSdk.addEventListener('onMessage', ...)` while the sender calls `zoomSdk.postMessage()`:

```javascript
zoomSdk.postMessage({ command: 'update-overlay', text: 'Q&A Time' });
```